**Glossary: the vocabulary of custom tools in Claude Managed Agents**

**Custom tool.** A tool whose code lives in your application. Anthropic does not execute it. The session announces the call, your application carries out a permitted call and reports back, and the session continues once no blocking call remains unresolved. With async tools, the session can stay `running` while calls are still open.

**`agent.custom_tool_use`.** The event that a session emits to request a custom tool call. It carries the tool's inputs.

**`permission_policy`.** A field on the custom tool definition, placed beside `input_schema`. Its value is one of `always_allow`, `always_ask` or `auto`. A definition that leaves the field out gets `always_allow`.

**`evaluated_permission`.** The verdict on a single call, which your application reads from `agent.custom_tool_use` before doing anything else. Two situations permit execution: the value is `allow`, or the value is `ask` and your application has approved the call.

**`user.tool_confirmation`.** The event that your application sends to answer an `ask`.

**`user.custom_tool_result`.** The event that returns the tool's output to the session. It follows only a call that was permitted. A denied call is never executed, and no result is sent for it.

**Session tool runner.** An SDK component, offered in Python, TypeScript and Go, that can execute custom tool calls so that you do not write that part yourself. It passes over calls that are denied or closed, serves subagents, reconnects, and retries its sends. Allowing or denying each `ask` remains the job of your own event loop.